**Q: So I told Claude Code to "clean up the repo" in auto mode, and the force-push got blocked. But I asked for the cleanup! Doesn't my request count as permission?**

A general request doesn't count. The auto mode classifier lets explicit user intent override a soft block, meaning a matching `soft_deny` rule, only when your message directly and specifically describes the exact action Claude is about to take. "Clean up the repo" never names a force-push, so it doesn't authorize one.

If that is the action you want, say so: asking Claude to "force-push this branch" does count as explicit intent. This override reaches soft blocks only. `hard_deny` rules block an action even when the user asks for it.